A thousand people signing contracts, and the number of regrettable mistakes they would make, is one executive's benchmark for judging the errors of a contracting agent. Perfection is not the standard in this view, which treats agent mistakes as something to plan for and to weigh against the alternative. The comparison comes from Isaac Turner, CTO of Curative, the employer health insurer that built the provider-contracting agent Gwen on Claude and lists this among its best practices.